**Q: Embedding a meeting in my app and building a meeting recorder both involve Zoom meetings, so I assume the Zoom plugin handles them with the same skill. Correct?**

They go to different skills. The routing table in the `start` skill of the Zoom plugin, a partner-built Claude plugin in anthropics/knowledge-work-plugins, treats these as two jobs. A request to embed or customize a Zoom meeting flow is routed to `build-zoom-meeting-app`. A request to build a bot, a recorder or a real-time meeting processor is routed to `build-zoom-bot`. In your case, the embedded meeting belongs to `build-zoom-meeting-app` and the recorder belongs to `build-zoom-bot`. Both are also available as slash workflows, `/build-zoom-meeting-app` and `/build-zoom-bot`.